A pending server tool call that Claude made directly gets executed by the Claude API on your next request. "Pending" means the response showed a `server_tool_use` block with no result block, alongside a client `tool_use` block. The request that triggers execution is the one whose `user` message carries only the client `tool_result` blocks and whose `tools` array is unchanged. The response to that request starts with the server tool's result block.